Suppose one of the tools linked to Tom's landscaping business fails to respond while his weekly growth briefing is being assembled. He would rather get a partial brief than none, but he also needs to know that something is missing. The marketing-monday skill in Anthropic's Small Business plugin tells Claude what to do when a connector, the link to an outside tool such as HubSpot or PayPal, fails: name it in the brief's sources line and continue. The run does not stop, and the failure is not hidden. The skill explains why: "A named gap is information; a silent one looks like good news." If Tom's brief showed no customer disputes only because PayPal had failed, the sources line would tell him that PayPal failed.